`endpoint_url` on a Claude API telemetry destination (beta) is the base URL of the collector's OTLP/HTTP endpoint, such as `https://gateway.example.com`. The URL has to use `https` and name the host by hostname, since an IP address is not accepted. If it states a port, that port must be 443. Query strings, fragments and an embedded username and password are not allowed, and the length is capped at 2,048 characters.